**Q: Is there a separate class for the model and prompt of each item in a Java Claude batch, or do I use the usual one?**

A separate one. In the Java SDK, `.params(...)` on `BatchCreateParams.Request.Builder` accepts only `BatchCreateParams.Request.Params`. The `MessageCreateParams` type used for regular Messages API calls can't be passed there. Switching is light work, since the batch builder offers the same `.model()`, `.maxTokens()`, `.addUserMessage()` and `.addTool()` methods:

```java
BatchCreateParams.Request.Params params = BatchCreateParams.Request.Params.builder()
    .model("claude-opus-5-6")
    .maxTokens(16000L)
    .addUserMessage("Draft a release announcement")
    .build();
```

Hand `params` to `BatchCreateParams.Request.builder().customId("announce-1").params(params)` and you have one request ready for the Message Batches API.